**A Verified connector that still doesn't qualify**

Verification alone isn't sufficient for letting new users sign up with Claude from a connector, a beta feature. A remote connector may hold a Verified listing, as it must since Community listings are ineligible, and still fall short because the listing is unpublished or has more than one server address. If those points check out, one setting on the listing remains to inspect: **Authentication requirement**, which has to read **Always required**.